**`_client.py`, `_base_client.py` and mixed ownership in anthropic-sdk-python**

`_client.py` and `_base_client.py` are core modules of anthropic-sdk-python, the official Python SDK for the Claude API, and both are generated files with custom code mixed in. The same holds for many other files outside the hand-written directories (`src/anthropic/lib/`, `examples/` and `tests/lib/`): hand-written methods, imports and whole blocks sit inside them. Generated files carry no marker comment, so a file's location doesn't show who owns a given line.